Downloading everything and discarding 95 percent of it is how a consulting firm's pilot-review script works today. It needs Claude Enterprise records for one practice group's organization and four named analysts.

The Compliance API can narrow the query itself. The Activity Feed, chats and messages, and the remote session list all accept `organization_ids[]`, which takes either the bare `uuid` from List organizations or the `org_`-prefixed ID.

For people, take the `user_...` IDs (such as `user_01WxYzAbCdEfGhJkMnPqRsTu`) from List organization users. The parameter name depends on the target:

| Query | Person filter |
| --- | --- |
| Activity Feed | `actor_ids[]` |
| Chats and messages | `user_ids[]` |
| Remote session list | `user_ids[]` |

The local session list is the exception. It has neither an organization filter nor a user filter, so local sessions are attributed through `user.id` on each session object.